Greenhouse sensor readings are analyzed by an agricultural startup through Claude Platform on AWS. Its monitoring dashboard shows no request traces, even though the receiving server allows both of Anthropic's listed outbound ranges, `160.79.104.0/21` and `153.61.208.0/20`.

The platform explains the gap. On Claude Platform on AWS, OpenTelemetry trace deliveries, the traces sent to a customer's system, come from addresses other than those two ranges. An allowlist built from the listed ranges won't match them. Copying a blocked sender's address out of the firewall log isn't a lasting fix either, because these other addresses can change.

The exception is wider than traces. On Claude Platform on AWS and on some other clouds and regions, some calls come from unlisted addresses, which can also change. The startup's server shouldn't assume that everything from Anthropic arrives from the two listed ranges.